**Getting a suggested next step in the editor**

Natalia moved from using Claude Code in the terminal to using it in VS Code. She missed seeing a proposed next message after Claude finished, and had taken to keeping common follow-ups in a text file to paste in.

Prompt suggestions cover this. Claude Code 2.1.325 (November 13, 2026) added them to the VS Code extension wherever the terminal shows them. When a suggested next prompt appears, Natalia presses Tab to accept it.

Her teammate finds the suggestions distracting and wants them gone. He turns them off by setting `promptSuggestionEnabled: false` in Claude Code's settings.json. The setting goes in the settings.json that belongs to Claude Code.